Nadia maintains a Model Context Protocol (MCP) server that her team built against the specification revision dated 2025-11-25. A colleague mentions that the protocol has moved on, and she wants to know whether she has skipped any revisions and which list of changes to review before planning her sprint.

The revision that came directly after 2025-11-25 was 2026-07-28. The MCP specification's Key Changes page for 2026-07-28 lists what changed since 2025-11-25, its previous revision, so Nadia has one step to cover. The major changes she should review include the removal of protocol-level sessions, the removal of the `initialize` handshake, the new `server/discover` method that servers must implement, the new `subscriptions/listen` stream for change notifications, and a required `resultType` field on all results.